**Three conditions that justify relinking after a token failure**

Before asking a customer to link their Claude organization to your app a second time, check three things. Does their user profile show as **Unlinked**? Is your app missing a refresh token for them? Did an attempt to refresh their OAuth tokens come back with `invalid_grant`? Relinking is the right step only when one answer is yes. This rule belongs to Claude Platform linked billing (beta) and applies when a Claude API request with the customer's access token fails with 401 `authentication_error`.